Diego, the lone sysadmin at an architecture firm, shut down the containers that let Claude reach the firm's project database server. He assumes the job is finished.

Stopping containers is only one part of retiring MCP Tunnels, the private beta that connects Claude to private-network MCP servers over Cloudflare's Tunnel service. The next teardown step is archiving the tunnel with a POST to the Tunnels API. Diego should generate a fresh API token for this step and revoke it once he is finished. With `TUNNEL_ID` already set:

```shell
read -rs API_TOKEN && export API_TOKEN

curl -X POST "https://api.anthropic.com/v1/tunnels/${TUNNEL_ID}/archive" \
  -H "Authorization: Bearer $API_TOKEN" \
  -H "anthropic-version: 2023-06-01" \
  -H "anthropic-beta: mcp-tunnels-2026-02-24"
```

The `read -rs` line hides the token as he pastes it. After archiving, he removes the stored credentials.